A finance engineer named Tomas builds quarterly workbooks cell by cell in a long script and would rather describe the workbook in words. Claude's Excel Skill, whose `skill_id` is `xlsx`, fits this job. The Claude Cookbook notebook "Claude Skills for financial applications" (October 15, 2025) passes a skill list beside the prompt to its own helper, `create_skills_message`, which places the list in the request's `container`. The request is a beta call in the Anthropic Python SDK (2.0.0 or later):

```python
skills = [{"type": "anthropic", "skill_id": "xlsx", "version": "latest"}]

# what the helper sends
response = client.beta.messages.create(
    model="claude-sonnet-5-5",
    max_tokens=4096,
    container={"skills": skills},
    tools=[{"type": "code_execution_20250825", "name": "code_execution"}],
    messages=[{"role": "user", "content": prompt}],
    betas=["code-execution-2025-08-25", "files-api-2025-04-14", "skills-2025-10-02"],
)

# how the helper is called
excel_response, excel_results = create_skills_message(
    client,
    financial_dashboard_prompt,
    [{"type": "anthropic", "skill_id": "xlsx", "version": "latest"}],
    prefix="financial_dashboard_",
)
```

The `prefix` argument sets the prefix for the downloaded files, so Tomas can tell his dashboard workbooks from other output.